Rafael runs a bicycle repair shop and has an idea for a booking app, with screens for customers and somewhere to store the appointments. He can explain the idea out loud in detail but has never programmed. What he wants is something he can talk to that turns the explanation into software and revises it with him.

Lovable, offered in the Claude Marketplace, is a software creation platform built around that way of working. It makes full-stack apps and websites through conversation, where full-stack means both the visible interface and the backend behind it. Rafael would describe what he wants to make, and Lovable would create it. The process does not stop at a first version: according to the listing, Lovable creates and iterates with the user as a technical partner, so Rafael can keep refining the booking app by continuing the conversation.